A trivia-night host bot runs on Claude Haiku 4.5, and marathon events pile up more history than its developer wants to trim by hand. The plan was to add a summarizing edit to the existing Messages API calls.

That plan doesn't fit this model. Threshold compaction on the Messages API (beta, `compact_20260112` edit) does not support Claude Haiku 4.5. The model gets compaction, meaning older history is replaced by a summary, only through Managed Agents, where the beta feature is always on. Three platforms offer that route: the Claude API, Claude Platform on AWS and Claude Models on Google Cloud (Anthropic managed). On each, the Managed Agents model list equals that platform's Messages API list plus Claude Haiku 4.5.

The developer can move the bot to Managed Agents and keep Claude Haiku 4.5, or stay on the Messages API and switch to Claude Haiku 5.5, which is supported there.